**Receiving typed tool arguments in a Go MCP server**

When a Go server for the Model Context Protocol (MCP) needs a tool's arguments, such as a latitude and longitude, it gets them as an ordinary struct. You define that struct and make it the third parameter of the function that does the tool's work, after `context.Context` and `*mcp.CallToolRequest`. That function is the tool handler, and its `mcp` types come from `github.com/modelcontextprotocol/go-sdk/mcp`.

```go
type ForecastInput struct {
	Latitude  float64 `json:"latitude" jsonschema:"Latitude of the location"`
	Longitude float64 `json:"longitude" jsonschema:"Longitude of the location"`
}

func getForecast(ctx context.Context, req *mcp.CallToolRequest, input ForecastInput) (
	*mcp.CallToolResult, any, error,
)
```